Two plugin tasks got direct support in Claude Code on March 5, 2026, with the 2.1.69 release. When a plugin lived in a subdirectory of a git repo, its source could point at that subdirectory through a new source type called `git-subdir`. When plugin changes were pending and the user did not want to restart Claude Code, the command that made them active was `/reload-plugins`.